# Comparison: switching models in a Claude chat and in Claude Code

Both a Claude chat and a Claude Code session let you change the model partway through. They differ in the control that you use and in the moment when the change applies.

**The control.** In a chat, the current model's name sits next to the send button. Clicking it lets you choose a model, and "More models" shows additional options. In Claude Code you type a command in the session and then choose a model from the menu:

```
/model
```

**When you can switch.** A chat accepts a model change at any point in the conversation. Claude Code accepts one during a session.

**When it applies.** In a chat, the new model takes over starting with Claude's next response. In Claude Code, the change takes effect immediately.

**Why many people needed both in December 2026.** Anthropic removed Claude Sonnet 4.6 from these two controls on separate dates. The model selector in Claude stopped offering it on December 8, 2026, for the Free, Pro, Max, and Ultra plans. The Claude Code model list dropped it on December 17, 2026, for the Pro, Max, and Ultra plans. Team and Enterprise plans and Claude Platform (the API) were not affected. A Pro subscriber moving to Claude Sonnet 5.5, the recommended replacement, clicks the model name beside the send button to change a chat, and types `/model` to change a Claude Code session.